**Q: Getting 529 errors in Claude Code. Can I make it wait longer before retrying?**

Yes, through an environment variable added in Claude Code 2.1.292:

```
CLAUDE_CODE_OVERLOADED_RETRY_BASE_DELAY_MS
```

A 529 response marks a request as overloaded. When Claude Code retries such a request it uses a backoff, a wait between attempts that is built on a base delay. This variable sets a longer base delay for that backoff. The changelog describes it specifically for overloaded (529) requests and does not state a default value for the delay.